A publisher's tool drafts long tabletop-game rulebooks and routes jobs among several Claude models. The developer hardcoded one output cap of about 100,000 tokens for all of them, which is more than the cheaper route on Claude Haiku 4.5 can produce.

Each model on the Claude API has its own maximum output. Claude Opus 4.5 and Claude Haiku 4.5 stop at 64K tokens. The maximum is 128K for Claude Fable 5.2, 5.1 and 5; Claude Mythos 5.2, 5.1, 5 and Mythos Preview; Claude Opus 5.6, 5.5, 5, 4.8, 4.7 and 4.6; Claude Sonnet 5.6, 5.5, 5 and 4.6; and Claude Haiku 5.5.

The router should set `max_tokens` per model, or send long drafts to a 128K model such as Claude Haiku 5.5. Thinking counts toward `max_tokens` along with the rulebook text.